The documented example for `anthropic_federation_rule_workspace`, a resource in the public beta Anthropic Terraform provider, fills its two required arguments in different ways. It sets `federation_rule_id` by reference, using the ID of another resource, `anthropic_federation_rule.example_federation_rule.id`. It sets `workspace_id` to a string literal, a placeholder tagged workspace ID that begins with the `wrkspc_` prefix.

```terraform
resource "anthropic_federation_rule_workspace" "example_federation_rule_workspace" {
  federation_rule_id = anthropic_federation_rule.example_federation_rule.id
  workspace_id       = "wrkspc_01AbCdEfGhJkLmNpQrStUvWx"
}
```